Even when Claude's request to your connector carries `idp_hint=claude`, you don't have to send a customer with an active session through another sign-in. Your authorization server may show them the permission screen right away, or it may handle them as if they were logged out. The choice is yours. In connector sign-up with Claude, a Beta Service, this check for an existing login to your product happens before the server looks at the parameter.